A cycling route app already has a function that returns current weather. The developer's workaround is a prompt telling Claude to write "WEATHER:" followed by a city, which a regular expression then picks out and sometimes misreads.

The Claude API offers a structured way: define the function as a client tool, one that the application runs itself. The definition is an object in the `tools` parameter with a `name`, a `description`, and an `input_schema` listing the arguments. For the Python SDK:

```python
tools = [
    {
        "name": "get_weather",
        "description": "Get the current weather for a given location.",
        "input_schema": {
            "type": "object",
            "properties": {
                "location": {
                    "type": "string",
                    "description": "City and state, e.g. San Francisco, CA",
                }
            },
            "required": ["location"],
        },
    }
]
```

Passing `tools=tools` to `client.messages.create` makes it available. Claude uses the description when deciding whether to call, and returns a `tool_use` block naming the tool and its arguments.